A finance analyst has been asked whether spending on AI coding tools shows up in what programmers deliver. He needs published per-person numbers from a large company, along with the period that they cover.

Anthropic's Salesforce case study, originally published Oct 26 2026, offers two. With Claude Code as the primary AI agent across Salesforce engineering, pull requests merged per developer rose 79% over the preceding year. A pull request is a proposed code change, and merging it means it was accepted into the codebase. The case study said this lifted effective output per developer 151% year over year.

In his memo the analyst should list the figures separately, since 79% refers to merged pull requests per developer and 151% refers to effective output per developer. He should label both as results that Anthropic reported about Salesforce.